On Monday, Kwame stopped Claude Code's sandboxed shell commands from writing to his repository's `.git` folder. On Tuesday he asked Claude to save its changes to version history, and `git commit` failed.

That failure is the expected cost. Under Bash sandboxing, a command can otherwise write to parts of `.git`, and malicious files planted there may make git write files or run programs outside the sandbox later. Blocking writes lowers that risk, but git commands that write, such as `git commit`, then fail inside the sandbox.

Kwame also develops a second branch in a linked worktree. There, the folder to block is the main repository's `.git` folder. If failing commits get in his way, the other way to lower the risk is auto mode with the regular permissions sandbox mode.